**Setting `allowed_callers` on the browser toolset**

*I figured any tool becomes scriptable once I list a code execution version in `allowed_callers`. Planning to do that for browser use, computer use and an MCP connector.*

None of those three can be called that way. Programmatic tool calling, which lets Claude invoke tools from code in the code execution container, excludes tools provided by an MCP connector, the browser use toolset (`browser_toolset_20260801`) and the computer use toolset (`computer_toolset_20260801`). The `allowed_callers` field controls who may call a tool, and on both toolsets it accepts only `"direct"`, meaning Claude calls the tool itself and not from a script. Reserve programmatic calling for tools outside this list.